The Intralinks DealCentre AI connector, an MCP server on the Claude marketplace, has no separate copy or cache of permissions from which it could serve stale data, according to its listing. The listing adds that when access to a document is changed or revoked, that change shows up immediately in what the connector's tools are able to return.